A rollup rule in TRES Finance with the status DISABLED is a superseded version rather than a live rule. Such rules are kept out of a review entirely: they are not fetched, they are not used as a point of comparison, and no finding is raised about them. Only rules marked Active or Pending are considered. This boundary is set for Claude by tres-rollup-review, the rule-review skill in the TRES Finance plugin for Claude Code.